# Code tab works, Claude tab fails with a client-certificate error

In Claude Desktop on third-party (3P) behind an LLM gateway, the Code tab may connect while the Claude tab fails with an error such as `No required SSL certificate was sent`. The location of the client-certificate settings can explain the difference, because `~/.claude/settings.json` goes unread by Claude tab sessions. If that file is where `CLAUDE_CODE_CLIENT_CERT` and `CLAUDE_CODE_CLIENT_KEY` are defined, relocate them, along with any other `CLAUDE_CODE_CLIENT_*` variable, into Claude Code managed settings.